No tool argument and no route in Claude Commerce Agents ever contains a user id, so the backend has to learn the caller's identity some other way. It reads it from the session object that every backend method receives. That object is created after the host application has authenticated the caller, and it holds the resolved principal: a merchant id and an operator in the merchant agent's case, a customer id in the shopping agent's. The backend guide of the anthropics/commerce-agents repository states the rule as "Bind identity at session start."